An equity analyst at a small fund spends her mornings gathering material on the companies she covers, and she wants to know whether Claude can be connected to a provider of company research data. One place to look is the Claude marketplace on claude.com, where Quartr is listed as a plugin. The listing describes Quartr in one line: "Financial data and AI infrastructure for company research." That description matches her need, since her work is company research. The listing page, at claude.com/marketplace/plugins/quartr, carries an "Add to Claude" option, which opens in a new tab. The same page names the tools that the Quartr plugin provides, among them `search_companies`, `get_financials` and `read_document`.